"View all projects" is a permission in Claude Security whose reach matters after the move from the earlier version to the latest one. Members who hold it can now see moved projects that were private before the move. Anthropic noted this visibility change in the Claude changelog entry of November 23, 2026, which announced the earlier version's retirement and the automatic move of most Claude Enterprise projects.